**Q: What shape does each item take when I build a follow-up Claude batch from refusals in Python, and how do I avoid submitting anything on days with zero refusals?**

Start with an empty list of `Request` items and append one per refusal. Each holds the original `custom_id` plus a `params` object with `model`, `max_tokens` and `messages`. Wrapping the submit call in `if retries:` means no batch is created when nothing was refused.

```python
retries: list[Request] = []
for entry in client.messages.batches.results(batch_id):
    result = entry.result
    if result.type == "succeeded" and result.message.stop_reason == "refusal":
        retries.append(
            {
                "custom_id": entry.custom_id,
                "params": {
                    "model": "claude-opus-4-8",
                    "max_tokens": 1024,
                    "messages": [
                        {"role": "user", "content": prompts[entry.custom_id]},
                    ],
                },
            }
        )

if retries:
    batch = client.messages.batches.create(requests=retries)
```

Here `client` is `anthropic.Anthropic()`, `batch_id` identifies the ended batch, and `prompts` is your own map from `custom_id` to prompt text.